**Usage and cost reports** is the read choice that gives a Claude for Government admin API key access to the Analytics API. A key created with it in the organization admin portal can read each member's usage and estimated cost, by the hour, along with the member's name and email address. The Analytics API doesn't return conversation content, files, or anything users type into Claude, and neither does the Compliance API.